The datapack-builder skill, which sits in the investment-banking plugin of Anthropic's financial-services GitHub repository, tells Claude to complete a final delivery checklist before it delivers a data pack (a standardized Excel workbook of financial data). The checklist has seven groups of items: structure, data accuracy, formatting of years and numbers, professional formatting standards, content completeness, documentation and final output.